**Long-running agent on the Claude API, and the invoice is higher than I budgeted. Which field do I look at before anything else?**

Start with the cache-read share in the `usage` block of your responses. In an agent loop, most input tokens should be billed as cache reads, meaning they were served from the prompt cache. Compare `cache_read_input_tokens` with the sum of `input_tokens` (uncached input) and `cache_creation_input_tokens` (tokens written to the cache).

A read count that looks small next to that sum points to two things to check. First, confirm that prompt caching is engaged at all. Second, confirm that the prefix, the opening part of the prompt, stays the same from one request to the next.